On his first week, a junior tester is told that the team's coding assistant can help with the hand-written test library. He is unsure what he can reasonably ask it to do.

The testdino-manual-tests skill, which ships in the TestDino plugin in the anthropics/claude-plugins-community GitHub repository, lists four good requests:

- create a manual test case
- update preconditions or steps
- list manual cases in a suite
- create a new manual test suite

He could ask Claude to write a case for the password reset screen, to correct the steps in an outdated case, to show the cases in one suite, or to start a suite for a new feature. Each of these fits the skill's scope, which is manual test cases and suites in TestDino. A request about manual execution runs falls outside it and should go to the manual-run tools.